Aisha's product team has had a Claude app in its Slack workspace for some time. Now that she is moving the team to the newer setup, she is tempted either to uninstall the old app first or to skip the install step because it looks finished.

Neither is right for Claude Tag, the Team and Enterprise feature that has Claude working in Slack channels. A team that used the earlier Claude in Slack goes through the same setup steps as everyone else, and its existing app stays in place.

The install step still has to be done. At claude.com/claude-for-slack, the admin clicks **Add to Slack** even though the app is present. This reinstalls over the existing app with its current permissions and keeps the settings. In most workspaces only a Slack admin can install the app, so Aisha may need one for this step.